**Q: My Zoom RTMS media handshake succeeded. I assume the "I'm ready" message goes back over the media socket, since that's where the data will come from?**

It goes over the signaling socket. The RTMS lifecycle guide in the partner-built Zoom plugin from anthropics/knowledge-work-plugins splits this step across the two connections. The client listens on the media WebSocket for the media handshake response, `msg_type: 4`, and confirms that `status_code` is 0. It then sends the Client Ready message, `msg_type: 7` with the `rtms_stream_id`, on the signaling WebSocket to start streaming.

```javascript
mediaWs.on('message', (data) => {
  const msg = JSON.parse(data);
  if (msg.msg_type === 4 && msg.status_code === 0) {
    signalingWs.send(JSON.stringify({
      msg_type: 7,                  // Client ready
      rtms_stream_id: streamId
    }));
  }
});
```